**Q: If I paste the support-desk runbook prompt from single-agent-loop-kit into Claude Code, where will it pause for me?**

The runbook in anthropics/single-agent-loop-kit says Claude Code stops four times and waits:

1. After the audit, it gives a verdict for each subagent with its evidence.
2. Before the paid run, it gives the eval it will use, the number of conversations and a token estimate with its basis.
3. After the baseline, it gives the score, the tokens used against the estimate, why each failing task failed, and any chain of subagents the eval has no task for.
4. After the fold, it gives before and after numbers and every task that changed.

Each stop is a short check-in with three parts: what it found, what it recommends and why, and one question for you.